**Self-test: interpreting Claude Managed Agents events**

These exercises cover sessions in Claude Managed Agents (beta header `managed-agents-2026-04-01`) used over raw HTTP.

**1. Name the parts of this streamed event.**

```
event: agent.message
data: {"type":"agent.message","id":"sevt_...","content":[{"type":"text","text":"I'll review..."}],"processed_at":"..."}
```

*Answer:* This is the server-sent events (SSE) format. The first line gives the event type and the second gives a JSON object. The fields `type`, `id` (prefixed `sevt_`) and `processed_at` appear on each streamed event. The `content` array carries the agent's output as blocks, and here it holds one text block.

**2. Which status events typically surround that message?**

*Answer:* `session.status_running` comes before it and `session.status_idle` comes after it.

**3. An `agent.mcp_tool_use` event shows `"evaluated_permission": "ask"`. The agent's permission policy is `auto`. Is this a fault?**

*Answer:* No. Under `auto`, a call with no determination is paused, just as calls under `always_ask` are. The call waits until the client answers. The same marker can appear on `agent.tool_use` and `agent.custom_tool_use` events.

**4. A client answers a paused `agent.custom_tool_use` event with a `user.tool_confirmation` whose `result` is `allow`. It then sends nothing more. What is missing?**

*Answer:* Two steps are missing. Approval does not execute a custom tool, so the client has to run the tool and then report the output in a `user.custom_tool_result` event posted to `/v1/sessions/$SESSION_ID/events`.